Priya maintains a dozen internal services. She likes what Claude Code can do with a repository, but she wants those abilities inside a program of her own, started by her code when a ticket arrives. Her first idea was to build the whole agent from scratch.

The Claude Agent SDK fits this need. It is Anthropic's software development kit for programmatically building AI agents that have Claude Code's capabilities. "Programmatically" is the key word: Priya's application creates the agent in code, and the agent brings Claude Code's capabilities with it.

Her services are written in TypeScript, so she adds the TypeScript Claude Agent SDK to the project from npm:

```sh
npm install @anthropic-ai/claude-agent-sdk
```